**Q: Does every message sent between Claude Code sessions get through, or does the receiving side have a say?**

The receiver has a say. When another session sends a message with `SendMessage`, the tool Claude uses for cross-session messaging, the receiving Claude Code session checks it against its own inbound controls. That check has three possible results:

- **Delivered:** Claude Code hands the message to the receiving Claude.
- **Held:** Claude Code sets it aside, then delivers it once you approve it or once a later change to the permission mode or settings allows it.
- **Refused:** Claude Code drops it, and it is not delivered.

A held message can therefore still arrive later, whereas a refused one is discarded.